A smart TV or a Meeting SDK device is the kind of hardware that the Zoom plugin's `zoom-oauth` skill cites as having no browser. For an app on such a device that serves other users or accounts, the skill recommends a General app with the grant type `urn:ietf:params:oauth:grant-type:device_code`. That is the grant described in RFC 8628 as the Device Authorization Grant, and the skill lists the use case as Device Authorization.